**Q: Can I manage my organization's service accounts from the Anthropic Go SDK? If so, which operations are covered?**

You can, through the beta service `client.Beta.Organization.ServiceAccounts`. It offers five methods that call paths under `/v1/organizations/service_accounts`:

- `New` creates a service account.
- `Get` retrieves one by its ID.
- `Update` changes one.
- `List` returns a page of them.
- `Archive` archives one.

Four of the five, `New`, `Get`, `Update` and `Archive`, return `*anthropic.BetaServiceAccount`, so the same handling code works for all of their results. `List` is the exception and returns `*pagination.PageCursor[anthropic.BetaServiceAccount]`. Each method takes a `context.Context` as its first argument and also returns an `error`.